**`[FACT NEEDED: ...]`**

`[FACT NEEDED: ...]` is a draft scaffold marker in Claude for Law School Clinics, the `legal-clinic` plugin in Anthropic's claude-for-legal repository. It appears in a draft at the point where a required fact is missing from the case notes. The marker assigns the next step to the student, who has to obtain the fact. The plugin's README states the rule briefly: "Student gets the fact; no guessing."